**I'd like to pause a Claude workspace over the holidays. Can I archive it from Python now and bring it back in January?**

Don't archive it for that, because archiving can't be undone. Within seconds, every Developer API key created for that workspace is archived as well, and keys scoped to the organization can no longer act in it. Historical data is kept for reporting.

When you are finished with a workspace for good, make this Anthropic Python SDK call with Admin API credentials, such as an Admin API key in `ANTHROPIC_API_KEY`:

```python
import anthropic

client = anthropic.Anthropic()

workspace = client.organization.workspaces.archive("wrkspc_01JwQvzr7rXLA5AGx3HKfFUJ")

print(f"id: {workspace.id}")
print(f"archived_at: {workspace.archived_at}")
```

The returned workspace has `id` and `archived_at`. The default workspace can't be archived.